**Our pilot of Claude's Microsoft 365 connector is done. Do I have to add every employee to the Entra apps to open it up?**

No, there's a single setting to change on each app. As a Microsoft Entra administrator, go to **Enterprise applications** in the Microsoft Entra admin center, open an app's **Properties**, and switch **Assignment required?** to **No**. Make that change for both of the connector's apps, **M365 MCP Server for Claude** and **M365 MCP Client for Claude**, since the limit was set on both. Everyone in your tenant, which is your organization in Microsoft Entra, can then connect to Claude's Microsoft 365 connector again. Each person still needs an active Microsoft 365 account in that tenant.